A roofing contractor types, "Write these 12 prospects an intro email," and worries the result will read like a robot wrote it.

In Anthropic's Small Business plugin, the outreach-composer skill directs Claude to learn how the owner writes before producing any draft. Claude first checks the shared voice profile, the record of the owner's writing style. If that profile is empty, Claude asks for samples, along these lines:

```
"Before I write anything, I want to sound like you. Can I read your
last 20 sent emails to customers? Or paste me three you were happy with."
```

The skill's gotchas file explains the reasoning: trust is won or lost on the first draft. A well-structured but generic email confirms the contractor's fear of sounding like a bot, and he returns to writing by hand. Asking costs one extra step, and every later draft inherits the voice.